# Branching path: from a workload to a data arrangement on Claude in Microsoft Foundry

Start at question 1 and follow the branch that fits. The path applies to calls to Claude through Microsoft Foundry.

**1. Does the organization handle protected health information (PHI)?**
Yes: use HIPAA readiness. Legacy zero data retention (Legacy ZDR) is not needed in addition. HIPAA readiness has its own requirements and exclusions, with Claude Code through Foundry among the exclusions, so review them before sending PHI.
No, and the question is about Legacy ZDR: go to 2.

**2. Has Anthropic enabled Legacy ZDR for this Azure subscription?**
No: it is off. Ask the Anthropic account team or the Microsoft seller for it. Only eligible customers can have it, and Anthropic must approve the request.
Yes: go to 3.

**3. Does the feature pass all three tests?**
- Anthropic's feature eligibility table marks it as eligible.
- The feature support list for Claude in Microsoft Foundry shows that Foundry offers it.
- It is absent from the list of what Legacy ZDR does not cover.

If it is not marked eligible or is excluded, Legacy ZDR does not cover it. If all three hold, go to 4.

**4. Is the model one of the Covered Models?**
Yes: these models require 30-day data retention unless the customer qualifies to use them with zero data retention. Ask the Anthropic account team about qualification even though the subscription has Legacy ZDR.
No: the subscription's Legacy ZDR covers the feature.